# Questions and answers: subagent features that depend on your Claude Code version

Subagents are specialized assistants that Claude Code delegates tasks to. Three of their behaviors hinge on two version numbers, v2.1.197 and v2.1.281.

**A colleague's `/agents` command opens tabs, and mine prints a message. Why?**
The tabs are the interactive wizard found in Claude Code v2.1.197 and earlier. Its Running tab lists live subagents, and its Library tab handles creating, editing, and deleting them. After that version, `/agents` answers with a reminder to ask Claude or to edit the `.claude/agents/` and `~/.claude/agents/` directories yourself.

**Can the `--agents` flag read its definitions from a file?**
Yes, with Claude Code v2.1.281 or later. The flag normally takes JSON on the command line, and the file form exists for definitions too large to pass that way. The file contains the same JSON object:

```bash
claude -p --agents ./agents.json "Review my changes"
```

**Does the file form work in an interactive session?**
No. It is limited to non-interactive mode, as in the `-p` command above, and Claude Code refuses a file path in an interactive session.

**Must the `prompt` in an `--agents` definition contain text?**
The `prompt` field, which carries the agent's system prompt, may be empty. An empty value requires v2.1.281 or later, the same minimum as the file form.

**What does an empty `prompt` do to the session?**
The separate `--agent` flag selects an agent as the session's agent. When the selected agent has an empty `prompt` and also lacks a `memory` field, the session keeps its system prompt as it was.